**What survives a refused delete in the new projects experience**

A thread session that another user owns or started is enough to stop the Claude Compliance API from deleting a project in the new projects experience. So is a thread or chat connected to the owner's computer, or a session count above 5,000. The failing call removes nothing, and it does not bring back sessions that a previous request for the project already deleted. The response from `DELETE /v1/compliance/apps/projects/{project_id}` is a 409 with a message like this:

```text
The "chan_01Hq7ZkXw3Tn5vB8mRc2LdPy" project was not deleted as it has sessions attached to it that this API cannot delete.
```